`select:cancel` is the Claude Code action to bind, in the `Select` context, for cancelling a question from Claude with one key press in vim mode. With another key bound to it in `~/.claude/keybindings.json`, pressing that key in the `Other` row closes a question where you select one option, whether the row is in INSERT or NORMAL mode. The bound key doesn't cancel in screen reader mode or in a question where several options can be selected. Use Escape in those cases.